**Q: I'm trimming permissions in my Claude Code GitHub Actions workflow that runs on Bedrock. `id-token: write` looks unrelated to reviewing code, so can I drop it?**

Keep it. GitHub requires `id-token: write` before it will issue the OpenID Connect (OIDC) token to the workflow, and that token is what your cloud provider exchanges for credentials. This holds for all three providers that the Claude Code GitHub Action supports: Amazon Bedrock, Google Cloud's Agent Platform, and Microsoft Foundry. When a run fails with an authentication error, this permission is one of the things to check.

The example workflows, saved in a file such as `.github/workflows/claude.yml`, grant it alongside three other permissions:

```yaml
permissions:
  contents: write
  pull-requests: write
  issues: write
  id-token: write
```